An administrator inherits a folder of scripts that manage her organization's MCP tunnels by calling `/v1/organizations/tunnels`. The scripts still run, and she has to decide whether a new lookup script should follow the same pattern.

Those paths are Admin API endpoints, and they have been superseded by the Claude API's Tunnels API, whose endpoints include `GET /v1/tunnels/{tunnel_id}` for fetching a tunnel by ID. The Admin API endpoints at `/v1/organizations/tunnels` remain available during a migration window, which explains why her inherited scripts keep working for now.

She writes the new script against the Tunnels API and plans to move the old ones over while the migration window lasts. Two conditions come with the move. The Tunnels API requires the `anthropic-beta: mcp-tunnels-2026-06-22` header, and it is in research preview, so it may change without a deprecation period.